**Pair-programming with Claude Fable 5 feels sluggish, but I'm nervous that `medium` effort will make it dumb. Fair worry?**

Less than you might expect. Claude Fable 5 still performs well at lower effort settings, and it often exceeds what prior models delivered at `xhigh`. Wanting a faster, more interactive working style is one good reason to reduce `output_config.effort`. Another is a task that completes but takes longer than it needs to.

As a map for Claude Fable 5: `high`, the default, suits most tasks, `xhigh` is for the most capability-sensitive workloads, and `medium` or `low` covers routine work. If you stay at `high` or `xhigh`, set a large `max_tokens`, which caps thinking and response text together.